The prerequisites for Linked billing, the Claude Platform OAuth feature through which customers pay for a product's Claude usage, are these three:

1. An OAuth app, which is the product's registration with Anthropic.
2. An identity provider that issues tokens to the product's back end.
3. A Claude organization that pays Anthropic directly.

The developer supplies the first two, and the customer supplies the third. Claude Platform OAuth is in beta, so it might not be suitable for production use.